An issue being worked on, an issue finished, and a build whose tests failed are marked by the GitHub labels `agent-building`, `agent-complete` and `tests-failed`. All three must already exist in the repository for the workflows of the archived Long-Horizon Coding Agent Demo. Each one is created with a call to `gh api repos/OWNER/REPO/labels` that passes a name, color and description, as in:

```bash
gh api repos/OWNER/REPO/labels -f name="tests-failed" -f color="D93F0B" -f description="Tests failed during agent build"
```